**To give someone a $5,000 monthly Claude Enterprise limit from Python, I pass `amount=5000`, correct?**

No. The Spend Limits API expects `amount` as a decimal string in minor units, such as cents, so $5,000 is `"500000"`. Setting or raising a per-user override (a cap written for one member) looks like this in the Python SDK's `beta` namespace:

```python
import anthropic

client = anthropic.Anthropic()

override = client.beta.organization.spend_limits.set(
    scope={"type": "user", "user_id": "user_01AbCdEfGh"},
    amount="500000",
    period="monthly",
)

print(override.id, override.amount)
```

`scope` names the member, and `period` makes the cap monthly. The object you get back includes `id` and `amount`. This write needs an Enterprise Admin API key with the `write:spend_limits` scope, and it works for Claude Enterprise organizations only.